**How can I spot members whose cap was set for them individually?**

*I've built against the spend limits report for a while, and I want to separate personal caps from inherited ones. What does a personal cap look like?*

Check `source`, the scope the limit was inherited from. In the example response of the beta List Effective Spend Limits endpoint (`GET /v1/organizations/spend_limits/effective`), the limit is the member's own per-user limit, and both `scope` and `source` use the user-scope shape:

```json
{
  "type": "user",
  "user_id": "user_01WxYzAbCdEfGhJkMnPqRsTu"
}
```

Here `user_id` is the tagged ID of the member the limit applies to. Other scope types include `seat_tier`, `rbac_group` and `organization`. This Claude API endpoint is supported for Claude Enterprise organizations only, not for Claude Console organizations.